The trivial-baseline test checks a Claude eval for annotation artifacts, which are surface patterns that give away answers. Run a no-op baseline, or a majority-class baseline that always gives the most common label, and compare its score with chance. A result well above chance means that the eval partly measures the artifact. Question length, keywords and option order are typical patterns that can be exploited without solving the task.